**Q: We already have an Eksplane cluster running and now I need a staging environment on it. Can the Claude plugin help, and what does it actually do?**

Yes, this is the job of the add-environment skill in the Eksplane plugin for Claude. It adds an Eksplane environment to an existing cluster, and staging is one of the environments it lists: dev, staging, demo, test, sandbox, prod or `<name>-recovery`. The skill copies the environment's configuration and fills it in, gives the environment its own state keys, and then checks and previews it. It assumes the cluster already exists. Installing the platform from a fresh checkout is handled by the plugin's setup skill.